`/employment-legal:matter-workspace`, a skill in the employment-legal plugin of Anthropic's claude-for-legal repository, has five subcommands, summarized in its argument hint:

```
<new | list | switch | close | none> [slug]
```

A slug is the short name of a matter. `new <slug>` creates a matter workspace, runs a short intake and writes `matter.md`. `list` shows matters with their status and an active flag. `switch <slug>` sets the active matter, `close <slug>` archives one, and `none` detaches from any active matter so that work happens at practice level only.